A high percentage on multiple-choice expert questions tells a scientist about expert knowledge, while a result on coding problems tells them about writing code. Each number is limited to the ability its standard test, or benchmark, measures. Learning what was tested therefore comes before trusting the figure, which is the advice given in AI Fluency for Scientists (beta), a course on Claude Academy.